Ming Forde keeps secrets in `.env` files scattered through a project on his Mac. He lets Claude Code's sandbox read the project folder but has a wildcard rule meant to block those files, and he wonders whether the broader permission wins.

Claude Code 2.1.236 settled this for the macOS sandbox. Wildcard read-deny rules, such as this pattern, now take precedence even inside regions where reading is otherwise allowed:

```
**/.env
```

The same release made two further changes to these rules. When a wildcard matches a directory, the rule covers that directory's contents. Renaming the denied file also no longer gets around the rule. For Ming, on macOS with 2.1.236 or later, the deny pattern holds inside the folder he opened for reading.